`betas=["interleaved-thinking-2025-05-14"]` is how the Anthropic Python SDK attaches the beta header that lets manual extended thinking continue between tool calls. The argument goes to the beta client, `client.beta.messages.create`, next to `thinking`, `max_tokens` and `tools`. Claude Sonnet 4.6, the model in this request, honors the header, although it is deprecated there.

```python
import anthropic

client = anthropic.Anthropic()

calculator_tool = {
    "name": "calculator",
    "description": "Perform arithmetic calculations.",
    "input_schema": {
        "type": "object",
        "properties": {
            "expression": {
                "type": "string",
                "description": "The math expression to evaluate.",
            }
        },
        "required": ["expression"],
    },
}

response = client.beta.messages.create(
    model="claude-sonnet-4-6",
    max_tokens=16000,
    thinking={"type": "enabled", "budget_tokens": 10000},
    tools=[calculator_tool],
    messages=[{"role": "user", "content": "What do 150 units at $50 each add up to?"}],
    betas=["interleaved-thinking-2025-05-14"],
)
```